**First time using the Folder plugin with Claude. Which skill explains what it can reach?**

That is `folder-onboarding`, the getting-started skill of the Folder plugin in the Claude Marketplace. Its description lists the topics it covers: the folders that the connection reaches, reading or changing, connecting again, guest folders, the apps, and undo. The listing names the situations it is meant for, which include a person's first use of Folder through the plugin and a question about what Folder can reach. Someone who wants to know which of their folders are visible over the current connection is asking exactly the kind of question this skill addresses.